To upload a new version of a skill from a shell, put the skill's ID in `SKILL_ID` and an API key in `ANTHROPIC_API_KEY`, then replace `/path/to/file` with a real path:

```bash
curl https://api.anthropic.com/v1/skills/$SKILL_ID/versions \
    -H 'Content-Type: multipart/form-data' \
    -H 'anthropic-version: 2026-10-21' \
    -H "Authorization: Bearer $ANTHROPIC_API_KEY" \
    -F 'files[]=@/path/to/file'
```

The uploaded files must share one top-level directory that has SKILL.md at its root. This curl command calls the Claude API's beta Create Skill Version endpoint.